Whether an application sends Messages API requests or runs Managed Agents, Claude Models on Google Cloud (Anthropic managed) gives it the same eighteen models with tunable token use. They are Claude Mythos 5.2, 5.1 and 5; Claude Fable 5.2, 5.1 and 5; Claude Sonnet 5.6, 5.5, 5 and 4.6; Claude Opus 5.6, 5.5, 5, 4.8, 4.7, 4.6 and 4.5; and Claude Haiku 5.5. For some models, the default level in Managed Agents differs from the Messages API default. The feature behind the tuning is the effort parameter.